Someone who manages a small support team had fixed a broken example while learning prompting and had never submitted a change to someone else's project. He needed the steps in order.

For the Bedrock edition of Anthropic's Prompt Engineering Interactive Tutorial, the contributing guidelines list six. He forks the repository and modifies the source in that fork. He makes sure local tests pass, then commits to his fork using clear commit messages. Next he sends the pull request, answering any default questions that appear in the pull request interface. The last step continues after submission: he should pay attention to any automated CI (continuous integration) failures reported on the pull request and stay involved in the conversation. The guidelines also point to GitHub's own help pages on forking a repository and creating a pull request.